**What is the main thing Syracuse University's digital chief wants Claude to accomplish?**

Jeff Rubin, Syracuse University's Chief Digital Officer, said his biggest goal is to "fundamentally change pedagogy," meaning the way teachers teach and students learn. In his view that model has not changed in over a hundred years: teachers lecture, students take notes, and then comes an assessment such as projects, reports or exams. He teaches a class of a couple hundred students and said the problem is the same whether there are 200 students or 15. Some find the pace too fast and others too slow, and a teacher cannot individualize it. Rubin expects AI will make that individualization possible.